**Giving an agent its own kernel**

Some Claude Code and Agent SDK deployments need a boundary where a flaw in the agent's kernel does not directly compromise the host. That requires a separate guest kernel, isolated at the hardware level by CPU virtualization extensions, and a virtual machine is the option that offers it. One caution applies before ranking it above everything else. How secure a VM is rests heavily on its hypervisor and device emulation code, so choosing a VM doesn't by itself beat an alternative like gVisor.